**Letting users import their console-era conversations**

*Planning a rollback of Claude Desktop from the Enterprise Admin Console to a managed profile. Which key lets people bring along the conversations they had while on the console?*

Use `claudeAiImport`. Set it in the managed profile you deploy for the rollback, with `enabled` set to `true`. That lets users import the conversations they created under the admin console's configuration. The step is needed because those conversations stay on the device after the move but don't appear in the app's history under the profile. The key belongs in the profile, alongside the rollback keys, such as `deploymentMode` set to `3p` and `disableDeploymentModeChooser` set to `true` for MDM or bootstrap delivery.